# Questions About Campaign Gift Pyramids in the Claude App

A gift pyramid divides a fundraising goal into tiers of gifts, starting with the lead gift. Claude draws one inline in the Claude app, with the qualified prospects needed behind each tier.

**Do I have to upload donor data or a spreadsheet first?**
No. There is nothing to upload. Type the numbers into your prompt, and a goal amount alone is enough for Claude to produce the shape.

**How far should I trust the prospect counts?**
They rest on sector rules of thumb, so your organization may close gifts at a better or a worse rate. Read the pyramid as a stress test and not as a ruling on whether to launch.

**Can Claude use our own conversion rate?**
Yes. Tell it what you know from past campaigns. With a top-tier conversion nearer 2-to-1, meaning two prospects per closed gift, the prospect counts tighten to reflect it.

**The pyramid shows amounts. Can it show how long the campaign takes?**
Ask Claude to convert it into a cultivation timeline. Each tier is then spread over the months it typically takes to move from a first real conversation to a closed gift. That layout helps answer a question such as whether 18 months is realistic given the pipeline you have today.

**Our board chair prefers reading to clicking. What can I send?**
Request the feasibility memo version. Claude writes up each tier's prospect gap as a paragraph, suitable for a board chair or for a consultant.